**Reviewing a pull request: it defers our MCP server's toolset and also removes the tool search tool as "redundant". Approve?**

Ask for tool search to be put back. The deferral half is right. On the Claude API's MCP connector, this setting defers the server's toolset:

```text
default_config: {defer_loading: true}
```

Anthropic tried it with a public GitHub MCP server on an earlier Claude model, and the run cost fell while accuracy stayed the same. The removal is the problem. In runs where the toolset was deferred and the request contained no tool search tool, not one run called the server's tools. Keep the tool search tool in any request that defers the toolset.